A small business owner with Shopify or Square as a storefront, PayPal, Square or Stripe for payments, or a CRM such as HubSpot, Monday.com, Salesforce or Zoho CRM already has the backbone that the review-reputation skill asks for. Only one of those tools is needed, whichever category it falls in, and everything else deepens the result. An owner who has linked nothing can still run it from the first day, according to its reference file. The skill ships in Anthropic's Small Business plugin, in the anthropics/knowledge-work-plugins repository on GitHub.